**Q: How do the MCP maintainers intend to test whether an SDK can be generated from the spec, and will AI models write the code?**

They plan a trial called the "generated-artifacts experiment." Under the Model Context Protocol (MCP) roadmap of 2026-11-16, the SDK Working Group would generate a candidate Tier 1 SDK and its companion quickstart examples from the specification. Both would then be validated against the conformance test suite. The group would publish its findings along with a recommendation for the next cycle. The role of models is one of the things that recommendation is meant to address: it would say which layers should be deterministic code generation and which should be model-assisted. The experiment is a planned deliverable rather than a firm commitment, so it may change or be deferred.